Billed token usage for Office agents is recorded per API call to Claude, as `input_tokens` and `output_tokens`, with `cache_read_tokens` and `cache_creation_tokens` added when the provider returns them. The same record names the `model`, the requested `max_tokens`, the conversation length at stream start (`agent.message_count`) and why the call ended (`stop_reason`, for example `end_turn`, `tool_use` or `max_tokens`). For support correlation, `request_id` holds the Anthropic API request-id header. In your custom OpenTelemetry collector, this is a CLIENT span under the root `agent.query` span, named `agent.stream`.